**The starter prompt "Please solve the following task:"**

"Please solve the following task:" is the initial evaluation prompt in the Claude Academy course "Claude with Amazon Bedrock". It consists of that one line followed by the task text from a test case, with no formatting instructions of any kind. Because nothing constrains the format, the course expects Claude's output to be more verbose than needed. The prompt is a deliberately simple starting point that gets refined in later iterations of the evaluation.

```python
prompt = f"""
Please solve the following task:

{test_case["task"]}
"""
```